A marketing manager at a software firm already has written rules for how the company should sound, yet the sales emails her team drafts with AI read as though any company could have sent them. She wants those rules applied each time something gets written.

The brand-voice-enforcement skill is built for this job. It belongs to Brand Voice, a Tribe AI plugin for Claude Cowork, kept in the `partner-built` folder of the anthropics/knowledge-work-plugins GitHub repository. The skill applies existing brand guidelines to sales and marketing content. It has Claude load the user's guidelines, apply voice constants (the brand personality that stays the same everywhere) and tone flexes (adjustments for content type and audience), validate the output, and explain the brand choices it made. The guidelines must already exist, because this skill enforces them and does not create them.